**Event stream endings and reconnect preparation**

The event stream of a Claude Managed Agents (beta) session with async tools can end while work remains. Streams can drop, and the server can close one with no error after several minutes pass without an event. A clean ending therefore doesn't prove completion. To be ready to reconnect, a client writes two records to storage that outlives it: each call's ID before it starts the call, and each call's result before it sends that result.